`"updates"` is a beta value for the `display` field under `thinking` in Claude API requests to Claude Fable 5.2. With `display: "updates"` set, each progress update that the model writes between tool calls comes back as a short summary. A progress update is the model's note on what it found and what it is doing next, delivered in a `thinking` block. Because the value is in beta, the request also needs the `thinking-display-updates-2026-08-18` header.